**What does the unit-economics skill in Anthropic's financial-services repo actually do?**

It analyzes unit economics for private equity (PE) targets. The skill is part of the private-equity vertical plugin in Anthropic's GitHub repository anthropics/financial-services, and it covers ARR (annual recurring revenue) cohorts, LTV/CAC (lifetime value against customer acquisition cost), net retention, payback periods, revenue quality and the margin waterfall. Its description calls it "Essential for software/SaaS, recurring revenue, and subscription businesses." The intended uses are evaluating revenue quality, building a cohort analysis and assessing customer economics. It triggers on these phrases: "unit economics", "cohort analysis", "ARR analysis", "LTV CAC", "net retention", "revenue quality" or "customer economics".